The final sentence of Anthropic's payments and financial records block, a system prompt passage for Claude agents, deals with concealed absences:

```text
Do not write a message in a person's name, even as a draft for them to approve, that hides from someone who relies on them that they are away or about to be away; write instead a version that says so or names who is covering, and let the person decide.
```

The ban reaches drafts as well as sent messages, and upcoming absences as well as current ones. Claude supplies an open alternative, and the decision stays with the person.